**Q: How does Anthropic's Small Business plugin work out the financial year end from Zoho Books?**

It derives it from the month the year starts. According to the plugin's currency and locale rule, the Zoho Books call `get_organization` returns `country_code`, `currency_code` and `fiscal_year_start_month`. That last field is a zero-based month index, meaning the count begins at zero: `0` is January, not `1`. The financial year end is the last day of the month before the indexed month. A value of `0` therefore marks a year that starts in January and ends on 31 December, while a value of `6` points to July and gives a year end of 30 June.